**I never set up a message thread. Does the Claude SDK tool runner use one anyway, and does that matter for schema failures?**

Wherever message threads are available, the beta tool runner uses one by default, with no setup from you. Running it without a thread is also possible.

The default matters in one rare situation: a response that doesn't match your schema. On models later than Claude 5.5, the stop reason `schema_enforcement_failed` can flag that mismatch, and the runner exits there unless you change the messages in that turn. In a message thread, however, some streams end with an API error in this case. If you stream through a thread, handle that error in addition to checking the stop reason.